**Seeing the newest requests for a higher spend limit**

To review who has asked for a spend limit increase, starting with the latest ask, send an HTTP GET to the path `/v1/organizations/spend_limit_increase_requests` on the Claude API. Ordering runs from newest to oldest, which puts the freshest entry at the top of the first page. Requests from people who have stopped being members do not show up. This operation is named List Spend Limit Increase Requests.